A build engineer runs Claude Code in a nightly pipeline with nobody watching. One morning the output is clearly missing the work of a plugin, and he wants his script to spot that kind of trouble at the start of a run.

Claude Code 2.1.111, released April 16, 2026, gave headless runs, meaning non-interactive ones, a signal for this. With the flag below, the init event began including a `plugin_errors` field:

```
--output-format stream-json
```

The field was included when plugins were demoted for unsatisfied dependencies, that is, when something a plugin depends on was not met. The engineer's script could read the init event from the stream, check for `plugin_errors`, and stop the job or raise an alert when it was present.